**The platform team asked what our gateway has to forward so that thinking carries over between turns. What do I tell them?**

Give them two items. In Claude API requests from a self-hosted Claude Managed Agents server, the model gateway has to forward:

* the `anthropic-beta` header, whole, and not only some of its contents
* the `thinking.block_binding` request field

Together, these let models keep their earlier thinking. Timing matters as well: the gateway should be configured this way before you restart your servers to apply the provider change. If the server uses the `gateway` provider with `format: anthropic-messages`, keeping earlier thinking also takes `inference.thinking_binding` set to `true`. Confirm the forwarding before you turn that setting on, or turns can fail.